An automation job for Claude Enterprise (claude.ai) might create a new group through the Admin API and then need a custom role attached to it. That second step cannot be scripted with the Admin API, which only reads custom roles and their attachments to groups. Someone has to make the attachment, or any edit to the role itself, in claude.ai organization settings (https://claude.ai/admin-settings).